**Q: I'm new to this space. Could you explain what Databricks, Dust and Genspark each do? I noticed all three among Claude's partners.**

Each appears in the Powered by Claude directory on claude.com, a curated list of businesses that use Claude. Databricks provides a unified analytics platform for big data and machine learning, which lets organizations process, analyze and derive insights from large datasets. Dust builds AI assistants for work that automate workflows and provide insights across various business functions. Genspark is an all-in-one AI workspace whose tools include AI Slides, AI Sheets and AI Docs. Genspark claims that any office work can now be done with a simple prompt, and its stated vision is the 3-day workweek.